To bring Zoom's ready-made video interface into a JavaScript file, a developer loads both the library code and its CSS. The library import is a default import named `uitoolkit`, and the stylesheet import points at a file in a `dist` folder:

```javascript
import uitoolkit from "@zoom/videosdk-zoom-ui-toolkit";
import "@zoom/videosdk-ui-toolkit/dist/videosdk-zoom-ui-toolkit.css";
```

As written, the two paths start differently: `@zoom/videosdk-zoom-ui-toolkit` for the library and `@zoom/videosdk-ui-toolkit` for the stylesheet. These lines begin the minimal Zoom Video SDK UI Toolkit example in the `ui-toolkit/web` skill of the partner-built Zoom plugin (anthropics/knowledge-work-plugins).